**Why an in-process MCP server cannot be declared in Claude Code config files**

An in-process Model Context Protocol (MCP) server has to be registered by an SDK host application, and the desktop app and Agent SDK applications are examples of such hosts. Declaring one in settings, `~/.claude.json`, or `.mcp.json` does not load it. Claude Code passes over the entry with this notice:

```
Skipped — MCP server "<name>" declares type "sdk", which only an SDK host application can register
```

The entries affected are those with `"type": "sdk"`.